**Q: We run Claude Opus 5.5 on the Claude API for one workload and Claude Opus 4.6 for another. Can both share one computer use tool definition?**

They can't, because these two models have no tool version in common. On the Claude API, Claude Opus 5.5 accepts only the `computer_toolset_20260801` toolset and answers earlier versions with a 400 error. Claude Opus 4.6 supports computer use solely through `computer_20251124`, and that version requires a beta header.

Claude Opus 4.7, Claude Sonnet 4.6 and Claude Opus 4.5 are in the same position as Opus 4.6. Opus 5.5 is likewise only one example of the models restricted to the toolset. Select the tool version per model in your configuration.